Someone who wants the pictures stored in a PDF can first inspect them without writing any out, and then save them. One poppler-utils tool, pdfimages, covers both steps: `-list` shows image info only, while `-all` saves the images in their original format. For extracting all embedded images with metadata, the command listed in the REFERENCE.md of the pdf skill in anthropics/skills uses the flags `-j -p`.

```bash
# All embedded images with metadata
pdfimages -j -p document.pdf page_images
# Image info only, no extraction
pdfimages -list document.pdf
# Original format
pdfimages -all document.pdf images/img
```